**Building the `thinking` parameter for an app that serves several Claude models**

Suppose a Python application lets its users pick a Claude model, and one function prepares the `thinking` argument for every Claude API call. A single fixed value cannot serve all models, because two forms exist. Adaptive thinking, `{"type": "adaptive"}`, is the form for Opus 4.6+, Sonnet 4.6+, and Fable and Mythos 5/5.1/5.2. Models older than those take `{"type": "enabled", "budget_tokens": N}`, where `N` is a token budget.

A small function captures the split. The application itself keeps track of which group each model is in and passes that as a flag:

```python
def thinking_param(uses_adaptive, budget):
    if uses_adaptive:
        return {"type": "adaptive", "display": "summarized"}
    return {"type": "enabled", "budget_tokens": budget}
```

The result goes into `client.messages.stream(..., thinking=...)` in the Anthropic Python SDK. The `"display": "summarized"` entry opts in to thinking summaries.

A wrong flag has a visible consequence on three models. Claude Opus 5.5, Claude Opus 5.6 and Claude Sonnet 5.6 accept adaptive thinking alone, and a request containing `budget_tokens` fails with a 400 error. The same holds for `disabled`, so a "no thinking" toggle in the interface must not send that value to any of the three.

Timing differs by model too. With Claude Sonnet 5.6 or Claude Opus 5.6, a thinking summary reaches the client only once its thinking block has finished. The display code for those two models should not count on summary text arriving while the block is still in progress.